Step 3 of the `termination-review` skill, part of the employment-legal plugin in Anthropic's claude-for-legal repository, covers jurisdiction-specific requirements. It instructs Claude to research four areas for the employee's jurisdiction before the termination plan is finalized: final-pay timing, payout of accrued PTO (paid time off), notices required at termination, and mass-layoff or plant-closing notices. For each area, the instruction is to cite primary sources and verify that the rule is current.